**Who reruns the build between rounds of fixes in the Claude Code Migration Kit's survey build, and when does it end?**

Only one process does: the daemon that owns the build. Under `prompts/05-survey-build.md`, the Step 4 prompt in Anthropic's kit, no other process reruns the survey build, which is the scripted build over the whole project. The daemon reruns it once per round, and the diagnostics from that run become the next error queue. Fixer agents have no compiler access, so they work from the queue and do not trigger builds themselves. The cycle of build, queue, fix and review repeats until the error count reaches zero.